# Pre-Release Checklist for an MCP Server

Use these checks before shipping a Model Context Protocol (MCP) server that targets specification revision 2026-07-28. `_meta` is the object in which MCP messages carry metadata.

**Does the server use only declared client capabilities?** Each request lists them in `io.modelcontextprotocol/clientCapabilities`, and the server MUST NOT rely on any that are missing. Test with a request that needs an undeclared capability. The required outcome is `MissingRequiredClientCapabilityError`, code `-32021`, with the missing items in `data.requiredCapabilities`. On HTTP the status MUST be `400 Bad Request`.

**Does every result identify the server?** Unless specifically configured not to, a server SHOULD add `io.modelcontextprotocol/serverInfo` to the `_meta` of each result. The value has type `Implementation` and gives the server's name and version, so the server is identified without any prior connection state. Since it is self-reported and unverified, clients SHOULD NOT lean on it for security decisions.

**Can clients trace notifications to their subscription?** Notifications sent over a `subscriptions/listen` stream MUST carry `io.modelcontextprotocol/subscriptionId` in `_meta`. The client uses it to correlate each notification with the originating subscription request.

**Is JSON Schema 2020-12 supported?** Servers, like clients, MUST support this dialect (version of JSON Schema) for any schema that lacks an explicit `$schema` field. They SHOULD also document the dialects they accept.

**Is the validator bounded?** Feed it a schema with deeply nested `allOf`, `anyOf`, `oneOf` or `if`/`then`/`else`, or with a very large `$defs`. These constructs can be expensive to validate, and a malicious schema could use them for Denial-of-Service. Implementations SHOULD impose reasonable limits, such as a per-validation time budget, a ceiling on the number of subschemas or a maximum schema depth.